Rosa, a freelance DevOps consultant, is setting approval rules for a client's agent. She expects to pick the rule with a string value and can't work out what to type or what belongs inside it.

The choice is made with a block. In the `anthropic_beta_bedrock_agent` resource, which describes a Managed Agents agent on Amazon Bedrock in Anthropic's public beta Terraform provider, a tool of `agent_toolset_20260401` such as `bash`, `edit` or `glob` has a `permission_policy`. That policy controls whether tool calls are auto-approved or require confirmation, and it offers three optional blocks: `always_allow`, `always_ask` and `auto`. For `bash` and `edit`, the schema lists no nested fields inside these blocks, so Rosa has nothing to fill in and writes them empty:

```terraform
tools = [{
  agent_toolset_20260401 = {
    configs = [
      { bash = { permission_policy = { always_ask = {} } } },
      { edit = { permission_policy = { auto = {} } } },
    ]
  }
}]
```